**The `Backgrounding cancelled` message (Claude Code v2.1.219)**

`Backgrounding cancelled — you have unsent text in the input. Send it or clear it, then press ← again.` was added in Claude Code v2.1.219. Pressing `←` moves a session to the background and opens agent view, the research-preview screen for background sessions, and Claude Code may wait before making the switch. Typing into the input during that wait cancelled the switch and showed this message, so that a typed draft wasn't lost.